**Self-Test: Versioned Claude Model Names**

Each question below gives a name that someone might use for a Claude model. Work out the exact Claude API model ID before reading the answer.

**1. A colleague asks to rerun last quarter's evaluation on "Opus 5". Which ID applies?**
`claude-opus-5`. The name identifies one specific model. It is not shorthand for the newer `claude-opus-5-6`, and Opus 5.5 has its own ID, `claude-opus-5-5`.

**2. What are the IDs for Claude Opus 4.6, 4.7 and 4.8?**
In that order: `claude-opus-4-6`, `claude-opus-4-7` and `claude-opus-4-8`. Each writes the version's dot as a hyphen.

**3. A comparison needs Claude Sonnet 4.6, Sonnet 5 and Sonnet 5.5. Which three IDs go in the run?**
`claude-sonnet-4-6`, `claude-sonnet-5` and `claude-sonnet-5-5`. As with Opus 5, the whole-number version has nothing after the `5`.

**4. A developer asks for "Mythos". Is the answer the same for everyone?**
No. "Mythos" and "mythos 5.2" both name `claude-mythos-5-2`, but only verified organizations have access to that model. Any other organization uses `claude-fable-5-2`.

**5. Someone requests "mythos preview". Should the code use `claude-mythos-preview`?**
The request resolves to `claude-mythos-5-2`, which succeeds `claude-mythos-preview`. The preview model is deprecated on the Claude API, with its retirement date still to be announced. The verified-organization condition from question 4 applies to the successor.

**6. Can a version number that nobody has confirmed be turned into an ID by following the hyphen pattern?**
No. Claude model IDs should never be guessed or constructed, because an incorrect ID causes an API error.